An online furniture store receives a flood of support emails. One step tags each message as "return", "delivery" or "damage" and sends it to a queue. A second step drafts a thoughtful reply while an agent waits. The developer runs both steps on the same model and finds the tagging slower than it needs to be.

Two models in the latest Claude lineup map onto these steps. Claude Haiku 5.5 (`claude-haiku-5-5`) is meant for high-volume, latency-sensitive tasks such as classification, extraction and routing, so it fits tagging emails, pulling out order numbers and choosing a queue. Claude Sonnet 5.6 (`claude-sonnet-5-6`) offers the best combination of speed and intelligence, which suits a draft that must be both good and quick.

The developer uses the Haiku ID for the sorting step and the Sonnet ID for the drafting step.